Cache hit rates for prompt caching in Claude's Message Batches API typically fall in a wide range, from 30 percent to 98 percent. Where a given user lands depends on that user's traffic patterns. The range describes typical experience and is not a guarantee, because batch requests are processed asynchronously and concurrently and cache hits are offered on a best-effort basis.